Where does the switch for citations go when Claude is asked about an uploaded PDF? It sits on the content block for that document in the Messages API request, next to `source`. A readable name for the document goes in the same place.

```python
doc = {
    "type": "document",
    "source": {"type": "file", "file_id": "file_011CNha8iCJcU1wXNR6q4V8w"},
    "citations": {"enabled": True},
    "title": "Q4 Report",
}
```

Either key may be left out. These are the optional `"citations"` and `"title"` fields of a `document` block referencing a Files API file, shown here in Python.